A technical writer noticed a misheard function name while speaking to Claude Code and corrected it on the keyboard. The recording ended at once, and she can't get the microphone going again on that message.

She is in tap mode of Claude Code CLI voice dictation, the mode that `/voice tap` enables and `Space` toggles. Her footer shows `dictation stopped: the prompt changed`. That message means that the prompt's text changed, for example because she typed in it. Editing the prompt stops a tap-mode recording, and adding to dictated words by voice is possible only while they are unedited.

To dictate again, she has to send or clear the prompt first. She can finish the sentence by typing and press `Enter`, or clear the input and tap `Space` on the empty prompt to begin a new recording.